**Q: My StockPilot eval run finished with a number I didn't expect. How do I tell whether I broke something, and what should I look at first?**

Start with the summary line of the eval CLI's output. In the StockPilot workshop (Code with Claude 2026, anthropics/cwc-workshops), that line carries a reference range, which shows whether your score is normal LLM variance or a real problem. The workshop puts that variance at ±8 points per run, so some movement between runs is expected. For any task that failed, the workshop says the **Why** column is the thing to read.